An editor responsible for a product's manuals reviews proposed changes before anything goes out. She is considering letting Claude work with the manuals and asks whether it has any way to deal with proposed edits, or only with finished files.

The Promptless plugin for Claude, listed on the Claude marketplace, has four tools with "suggestion" in their names: `search_suggestions`, `get_suggestion_diff`, `update_suggestion` and `close_suggestion`. By name, they cover searching suggestions, getting a suggestion's diff (a view of what differs between two versions), updating one, and closing one. The plugin also includes a tool called `request_changes`. These five are separate entries from the file tools such as `edit_documentation_file` and `write_documentation_file`. The listing gives the tool names without parameters or descriptions, so the names are what she can check against her review routine.